Every call to a deprecated Claude model needs a new target before the model's retirement date, because requests to a retired model fail. Running the application thoroughly against the candidate model, with plenty of time left, shows how it handles the tasks the application really performs. The candidate may be any Claude model with Active status (fully supported and recommended for use), or the one Anthropic designates as the recommended replacement.